Automatic caching is a Claude Platform setting for prompt caching, the feature that saves Claude's processed prompt state so that requests with the same prefix can reuse it. With automatic caching set, the cache breakpoint is applied automatically to the last cacheable block. The breakpoint therefore moves as the conversation grows, which is one of Anthropic's lessons for prompt cache management.